**Q: With Claude in Microsoft Foundry, how do I point `ant` at a different URL? I tried `--base-url`, and my `ANTHROPIC_CUSTOM_HEADERS` value doesn't seem to be applied either.**

Neither applies on Foundry. The `ant` CLI sends Foundry credentials only to your Foundry resource, so `--base-url` and `ANTHROPIC_BASE_URL` are not used, and `ANTHROPIC_CUSTOM_HEADERS` is not applied either.

To send requests to another URL, use the Foundry-specific setting: the `--foundry-base-url` flag or the `ANTHROPIC_FOUNDRY_BASE_URL` environment variable. Two details matter. First, set it in place of the resource, meaning instead of `--foundry-resource` or `ANTHROPIC_FOUNDRY_RESOURCE`. Second, include the `/anthropic` path in the URL you give it. Your Foundry API key or Microsoft Entra ID token is still how you authenticate.